`ctx.tabURL`, available to the `confirm` approval callback of the Anthropic TypeScript SDK's beta browser toolset (`browser_toolset_20260801`), is the target tab's URL in the driver's last report. The page may have moved since that report, and an approved call runs wherever the tab is by then. The value is `undefined` on the first call and for a tab the report does not list. That means the page is unknown, not that the tab is empty.

```ts
const page = ctx.tabURL ? shown(ctx.tabURL) : 'an unknown page';
```

`shown` is your function that escapes a value for display.